An engineer at a hotel group has a script that defines the same analysis assistant from scratch each time a property manager submits a bookings file. She suspects the definition could be made once and reused.

Claude Managed Agents is designed that way. The agent (model, system prompt, tools) and the environment (container spec) are created once, and a new session is created for each conversation. A session binds the agent to the environment and any mounted files. Passing the agent's `id` and `version` reuses the versioned agent that already exists. With the Anthropic Python SDK:

```python
session = client.beta.sessions.create(
    environment_id=env.id,
    agent={"type": "agent", "id": agent.id, "version": agent.version},
    resources=[{"type": "file", "file_id": dataset.id,
                "mount_path": "/mnt/session/uploads/bookings.csv"}],
    title="Bookings analysis",
)
```

Here `dataset` is the manager's file, uploaded with `client.beta.files.upload`. She stores the environment ID, agent ID and agent version, and supplies them for each new submission.